RED, YELLOW and GREEN are the labels of the risk framework used to identify critical clauses and potential issues during one Claude marketplace plugin's automated contract review. Where professional expertise turns out to be needed, the same tool puts the user in touch with a network of licensed attorneys. Both the color-coded assessment and the attorney connection come from the LegalZoom plugin, and the network is LegalZoom's own.